# Five Plausible Shortcuts That Are Wrong in EFS Platform Setup

Each shortcut below sounds reasonable to a team preparing to offer Enterprise Frontier Safeguards (EFS) to customers on Claude Platform.

**"One organization with two workspaces will keep things apart."** It won't satisfy EFS. Customer traffic belongs in one organization and the company's internal use of Claude in another. The EFS card in the Verification Portal can create or link the internal organization during its setup steps, and a link made there stays for good.

**"Accept the terms now and sort out the use type afterward."** The check comes first. Under **Programs**, the **Enterprise Frontier Safeguards** card should mention customers. If it doesn't, select **Customer use** at the portal's prompt before accepting, knowing that the company can't switch back by itself. When the option never appears, halt and ask the Anthropic account team.

**"Our account team can mark the current organization as PHI-free for us."** For a company that has both a Business Associate Agreement (BAA) with Anthropic and Legacy Zero Data Retention (ZDR), that confirmation about protected health information (PHI) is off limits through the account team just as it is in the portal. Such a company uses EFS in a new organization.

**"Create the workspace today and deal with the key later."** Customer-managed keys are optional, but anyone using one, whether the platform's or a customer's, waits until **Encryption keys** appears on the Claude Console's Data retention page with **Organization** selected. Registering the key and creating the workspace both come after that.

**"The onboarding credential will do for the bucket script."** The Admin API steps for the platform's own bucket take a credential from "Authenticate your requests" instead. The bucket is registered with no user profile ID, and any key is created and validated but left unattached.